**`tool_result` as a reply to a malformed call**

The `tool_result` block of the Claude Messages API does more than carry tool output. It is also how your code rejects a call it finds invalid, such as a `tool_use` block whose `input` lacks a required parameter. State the problem in the block and set `"is_error": true`. Claude can then attempt the call again with corrections. The error text below is one your application writes itself:

```json
{
  "role": "user",
  "content": [
    {
      "type": "tool_result",
      "tool_use_id": "toolu_01A09q90qw90lq917835lq9",
      "content": "Invalid call: the required parameter 'location' is missing",
      "is_error": true
    }
  ]
}
```